The `retention overrides` 503 (type `overloaded_error`) from the Compliance API local session endpoints means a retention or data-handling setting for one or more requested sessions could not be evaluated yet.

```text
The local-sessions index cannot currently evaluate retention overrides for this page. Try again later.
```

On the retrieve and messages endpoints the text says `for this session` in place of `for this page`. The cause is the data and settings of the organization that ran the session, not load. It can persist for an extended period, so don't keep a walk open waiting for it to clear.